# Briefing: Environment Settings for a Zoom Meeting SDK Web App

Some settings in the Zoom Meeting SDK for Web reflect where and how the app is served. This briefing collects the ones shown in the Zoom plugin's Meeting SDK web reference, part of Anthropic's knowledge-work-plugins repository, for Client View, the full-page interface built on `ZoomMtg`.

**Cross-origin headers.** For optimal performance the reference recommends two headers, known as COOP and COEP:

```
Cross-Origin-Opener-Policy: same-origin
Cross-Origin-Embedder-Policy: require-corp
```

The plugin's Client View example adapts to their absence. Alongside `leaveUrl` and the `success` and `error` callbacks, its `ZoomMtg.init()` call passes the line below, so `disableCORP` becomes true whenever the page has no COOP/COEP headers:

```javascript
disableCORP: !window.crossOriginIsolated, // Disable if no COOP/COEP
```

**Zoom for Government (ZFG).** A government application applies for its SDK credentials at the ZFG Marketplace (marketplace.zoomgov.com). It then chooses between two approaches. One is to set the `@zoom/meetingsdk` dependency to a ZFG-specific version, which the reference shows as `"@zoom/meetingsdk": "3.11.2-zfg"`. The other is to configure ZFG endpoints, which in Client View means calling `ZoomMtg.setZoomJSLib('https://source.zoomgov.com/{VERSION}/lib', '/av')` and adding `webEndpoint: 'www.zoomgov.com'` to the init options.

**Users in China.** The same `setZoomJSLib` function selects the China-specific CDN, this time with the host `jssdk.zoomus.cn`. It must be called before `ZoomMtg.preLoadWasm()`, the call that preloads WebAssembly:

```javascript
ZoomMtg.setZoomJSLib('https://jssdk.zoomus.cn/{VERSION}/lib', '/av');
ZoomMtg.preLoadWasm();
```